An analyst covering hospital groups and medical device makers is weighing a workforce data provider. Her conclusions depend on jobs being sorted into the right categories, so she asks how often the sorting is correct, especially in her own field.

For Aura Intelligence, the figures appear in Anthropic's case study on the company. Aura uses Claude in Amazon Bedrock to classify workforce data such as job titles, and the case study reports 94% overall classification accuracy. In three sectors it reports 100% accuracy: tech, finance and medical. The analyst's field is one of those three. A colleague covering any other industry should look to the 94% overall figure, since the 100% result is stated only for tech, finance and medical.